The person who set up a video game publisher's plugin release pipeline credentials is leaving next month, and the build engineer worries that uploads to the company's Claude Enterprise organization will stop on her last day. He considers pasting the current key into the repository so that nobody loses track of it.

Neither the worry nor the workaround is warranted. The pipeline uses the Plugins API, which authenticates with an Enterprise Admin API key, and such keys belong to the organization. They keep working after the person who created them leaves, so her departure does not interrupt the uploads. Keys should not be checked into source control or shared, which rules out committing it. The pipeline can instead read the key at run time from the `ANTHROPIC_API_KEY` environment variable.